**One Prospect, a List, or No Mail Connector: outreach-composer Output Compared**

The outreach-composer skill in Anthropic's Small Business plugin (GitHub repository anthropics/knowledge-work-plugins) shapes its output to the situation. Its template covers three cases.

| Case | What Claude is told to deliver |
|---|---|
| One prospect | The sequence, ending in a "Before this sends" block and a question |
| A list of prospects | One fully worked example plus the personalization plan |
| No mail connector | Copy formatted to paste into the owner's own email |

**One prospect.** The closing "Before this sends" block gives the message count, the recipients, the sending account, the number of days and any contact-confidence warnings. Claude then asks, "Want changes, or should I queue it?"

**A list.** Alongside the single worked example, the plan includes a table showing how message 1 opens for each of the other companies. In the skill's sample, every prospect gets the same 4-message sequence, while each first message starts from that company's own trigger, such as "Second location opened in February". Shared openers and merge-field templating are not used, and a company with no trigger found receives a shorter, honest cold intro.

**No mail connector.** This case is called draft-only mode. The skill tells Claude to say so without apology and to put a plain header with the send day on each message, so that the owner can work the sequence manually. The sample wording also offers tracking, on the condition that the owner reports what was sent:

```
No mail connector, so these are drafts to paste into your own email. Send order
and timing are noted on each — I'll track what went out if you tell me.
```